**Who decides when a founder email goes out**

A fund's chief operating officer is comfortable letting Claude research companies, but she wants to know at which points a person gets to stop or redirect the work before a founder hears from the firm.

The `deal-sourcing` skill in the private-equity plugin of Anthropic's anthropics/financial-services repository builds in three such points. It tells Claude to:

- always present the company shortlist for user review before drafting emails
- never send emails without explicit user approval
- ask before drafting if the user's firm intro or investment criteria aren't clear

In practice the user sees the targets first, supplies an unclear firm intro or criteria when asked, and then reviews the drafts, which is the last step in the skill's example interaction. This matches the repository's README, which says that every output is staged for human sign-off and that the user is responsible for verifying outputs.